**Q: Is there a checklist of good habits for account reconciliations in Anthropic's finance plugin?**

The plugin's reconciliation skill lists eight best practices: timeliness, completeness, documentation, segregation, follow-through, root cause analysis, standardization and retention. In brief, Anthropic's finance plugin asks teams to finish within the close calendar deadline, reconcile all balance sheet accounts on a defined frequency, and record the preparer, reviewer, date and explanations. It asks them to keep the reconciler separate from the person who processes the account's transactions, track open items to resolution, and fix the process issue behind recurring items. The last two practices are using consistent templates and procedures and keeping records according to the organization's document retention policy.